To debug his launch script, Rafael dumps every environment variable into a log file. He figures that the company's IP allowlist makes any token in there useless to outsiders.

That dump includes `CLAUDE_CODE_OAUTH_TOKEN`. In Claude Code self-hosted environments (public beta, Team and Enterprise plans), this is the OAuth access token that the child process uses for model inference, with a lifetime of about 30 minutes. The IP allowlist should not be relied on to bound its use. Rafael must treat it as a bearer credential that stays usable for roughly 30 minutes if leaked, and must not log it, write it to disk, or forward it outside the session container.

The runner re-mints the token before expiry and sends it over the child's stdin, so a wrapper script that doesn't keep stdin attached sees only the initial value. Behind a self-hosted Agent Proxy, the token works only through the proxy, unless the runner registers directly.